**Keeping a local copy of Claude Academy enrollments current**

A sync job can ask the Admin API for enrollments changed since its previous run. It should expect some overlap, because a start time can also bring back records that last changed a little earlier. The request must sort by `updated_at` and give the time with a zone. The start is set with `updated_at[gte]` or `updated_at[gt]`, and an end, if wanted, with `updated_at[lte]` or `updated_at[lt]`:

```
GET /v1/organizations/academy/enrollments?order_by=updated_at&updated_at[gte]=2026-10-08T18:04:10Z
```